`Worktree not removed` is a Claude Code message that can appear when you delete a background session. It means the removal of the session's worktree, the separate checkout where the session edited files, didn't finish. The unfinished step belongs either to Claude Code itself or to a `WorktreeRemove` hook you configured. Before doing anything else, push any commits and copy out any files you want to keep. After that, follow what the message says.